**Resisting the urge to test everything at once**

Asked to measure one part of a Claude application, a builder notices five other flows in the codebase and considers covering them all in a single suite. The better move is to deliver the requested eval and end there. Each remaining flow would get an eval of its own, for a total of six if all were eventually measured. The all-in-one alternative is a recognized failure mode, the grand unified eval, and the rule that guards against it reads "one flow, one eval."